Designing a private chunk format between a backend and a chat page is unnecessary with the Claude TypeScript SDK. The server can pass the SDK's stream along as an HTTP response, and the page can turn it back into an object with `.on("text")` and `finalMessage()`, holding no API key. One caution applies: thinking and tool-call events travel too, so an app that hides them should transmit only text. The calls involved are `toReadableStream()` and `MessageStream.fromReadableStream()`.

```typescript
// Server route; stream comes from client.messages.stream({...})
return new Response(stream.toReadableStream());
```

```typescript
// Browser
import { MessageStream } from "@anthropic-ai/sdk/lib/MessageStream";
const relayed = MessageStream.fromReadableStream(res.body!);
```